After reading a long launch memo, a general counsel often finds herself asking what her actual options are now. She would like a review to finish with concrete choices while leaving the decision to her.

The launch-review skill in the product-legal plugin of Anthropic's claude-for-legal repository is written to close that way. It tells Claude to end with a next-steps decision tree, a set of branches describing what could happen next, as defined in the `## Outputs` section of CLAUDE.md, the plugin's configuration file. Claude is to customize the options to what the review just produced, so a memo that found a blocking issue offers choices that fit that finding. The division of labor is stated in one sentence: "The tree is the output; the lawyer picks." Claude lays out the branches, and the general counsel selects which one to follow.